`enabledPlugins` in a repository's `.claude/settings.json` names Claude Code plugins to enable, but it doesn't install them. After the marketplace (the plugin catalog) is registered, every contributor installs the plugin at project scope:

```bash
claude plugin install <name>@<marketplace> --scope project
```

Before that command runs, the **Errors** tab of `/plugin` can show a line that ends in `isn't installed here`. One case needs no install: a local `directory` or `file` marketplace that lists the plugin with a relative-path `source`.